**Q: How should I write the system prompt for an agent in a Claude Code plugin?**

The system prompt is the Markdown body of the agent file. The agent-development skill in Anthropic's plugin-dev toolkit says to write it in the second person, addressing the agent directly. Its standard template opens with "You are [role] specializing in [domain]." and continues with five sections: Your Core Responsibilities, Analysis Process, Quality Standards, Output Format and Edge Cases. An abridged version follows:

```markdown
You are [role] specializing in [domain].

**Your Core Responsibilities:**
1. [Primary responsibility]

**Analysis Process:**
1. [Step one]

**Quality Standards:**
- [Standard 1]

**Output Format:**
Provide results in this format:
- [What to include]

**Edge Cases:**
Handle these situations:
- [Edge case 1]: [How to handle]
```